A hotel's guest-messaging assistant has run on the same instructions and request settings since launch. The developer is ready to test newer Claude models for a cheaper setup and plans to start collecting numbers this morning.

One step belongs ahead of any measurement he intends to keep. Dated prompt content and legacy request parameters corrupt every later comparison in an eval-driven cost search, so both get cleaned first. He runs the `prompt-audit` procedure on the existing prompt, and he checks each request parameter against the current Claude API surface, using the model-migration guide.

The audit is cheap, runs once, and removes noise from everything after it. It follows the caching health check and precedes the search over model tiers and effort levels. If he skipped it, a model swap judged under the old prompt could mis-rank the models.